**More provider requests from shell-heavy tasks**

A platform engineer reviewing traffic to his company's model provider sees extra requests whenever analysts run Cowork tasks full of shell commands in Auto mode. One analyst also reports a command that never ran. The company has a third-party (3P) deployment of Claude Desktop.

Both observations fit a change in Claude Desktop v5.1231.0, dated 2026-11-10. For 3P deployments, Cowork tasks in Auto mode were changed to wait for Auto mode's check before each shell command, which usually means one more request to the provider per command. A command that the check blocks does not run, and neither does a command that it cannot check.

He can tell the analyst that her missing command may have been either blocked or uncheckable.